**Which model ID is behind this name?**

A configuration file at a logistics company names its Claude model by an alias, an alternative name that stands for a model ID. Tomasz is writing the nightly report of test runs and wants each entry to record the model ID itself. So far he has been asking colleagues which ID the alias means.

The Get a Model endpoint of the Claude Models API, `GET /v1/models/{model_id}`, answers that question. Its response serves two purposes: finding information about a specific model, and resolving a model alias to a model ID. Tomasz sends the alias in the path and reads the `id` field of the response:

```bash
curl https://api.anthropic.com/v1/models/$MODEL_ID \
    -H 'anthropic-version: 2026-10-21' \
    -H "Authorization: Bearer $ANTHROPIC_API_KEY"
```

With `$MODEL_ID` set to the alias, the same response also gives him the rest of the model's information.